Samira leads a small consulting group that builds most of its client work on Power Platform. She would like a reusable body of knowledge about that one technology, with some reference material kept close at hand and the rest looked up from Microsoft's documentation when a question arises.

The `microsoft-skill-creator` skill in the Microsoft Docs plugin for Claude helps users build exactly this. It produces custom hybrid knowledge packages for specific Microsoft technologies. "Hybrid" refers to the two parts that a package combines: local reference content, and dynamic documentation lookups. For Samira, the specific technology would be Power Platform, which is among the areas the plugin covers along with Azure, .NET, Windows and Microsoft 365.

It is one of three skills included in the plugin, alongside `microsoft-docs` and `microsoft-code-reference`.